Claude may surface a message from a public Slack channel it never joined, yet still be unable to take part in that channel. The two abilities have different reach in Claude Tag. Participating requires membership, which someone grants by sending `/invite @Claude`. Locating a message by keyword relies on workspace search, the ordinary search available to every Slack user, which covers public channels whether or not Claude belongs to them. In a channel that includes guests, workspace search isn't available, and admins have the option of limiting it to the channels where Claude is a member.